**Letting a slow deployment tool finish in the background**

A deployment tool that runs for several minutes is a good candidate for async tools on the Claude Messages API: the application marks the call as running, and Claude carries on until the result is sent. That plan fails if the call comes from Claude's code under programmatic tool calling, since such calls can't be async. The fix is in the tool's definition, which should make Claude the direct caller. Either leave out the `allowed_callers` field or set it as follows:

```json
"allowed_callers": ["direct"]
```